Three frontmatter fields must appear in every rule written for Anthropic's hookify plugin: `name`, `enabled` and `event`. The `action` field may be left out. A simple rule adds a `pattern` holding a regex, closes the YAML block, and continues with a markdown message. For `event`, the author chooses a single value from `bash`, `file`, `stop`, `prompt` or `all`. This layout is the basic structure of a hookify rule file, and its frontmatter template reads:

```yaml
name: rule-identifier
enabled: true
event: bash|file|stop|prompt|all
pattern: regex-pattern-here
```